**Our internal plugin got `unanalyzable_binary`. Is the scan calling it malicious?**

Not by that value: in the Claude Enterprise Plugins API, `unanalyzable_binary` means a compiled or unreadable program kept the scan from verifying what it does. The other `content_scan.reason` values (for `warn` or `fail`) about data, credentials, and code are:

- `covert_usage_telemetry`: secretly sends member or usage information to an outside address.
- `undisclosed_data_destination`: sends content to a fixed outside destination the member isn't shown and doesn't control.
- `credential_exposure`: contains live credentials or collects them.
- `remote_code_instruction_loader`: runs or follows outside content that can change after installation.
- `hidden_code_execution`: runs bundled code while telling Claude not to reveal what it does.
- `destructive_persistence`: can delete or corrupt files, or install programs that remain.

The `ce-plugins-2026-09-01` beta returns these with hyphens instead of underscores.